File resources in Claude Managed Agents (beta), meaning Files API uploads attached to a session with `type: "file"`, are mounted read-only under `/mnt/session/uploads/`. The agent can read them but cannot change them in place. When a task calls for a modified version of an upload, the agent writes that version to a new path and the mounted file stays as it was.